**Troubleshooting: audio problems in a Claude and ElevenLabs voice assistant**

These entries apply to a Python assistant that streams a reply from Claude, buffers the text until `.`, `!` or `?` appears, and sends each finished sentence to ElevenLabs text-to-speech (TTS), as in the Claude Cookbook notebook "Low latency voice assistant with ElevenLabs".

**The last words of a reply are never spoken.** Sentences leave the buffer only when punctuation arrives, so a reply that ends without it leaves text behind. Make one more TTS call once Claude's stream has ended:

```python
if sentence_buffer.strip():
    audio_gen = elevenlabs_client.text_to_speech.stream(
        voice_id=VOICE_ID,
        output_format="mp3_44100_128",
        text=sentence_buffer.strip(),
        model_id="eleven_turbo_v2_5",
    )
    sentence_audio = io.BytesIO()
    for chunk in audio_gen:
        sentence_audio.write(chunk)
    audio_chunks.append(sentence_audio.getvalue())
```

Here `sentence_buffer` holds the unspoken text and `audio_chunks` is the list of finished audio. The guard skips the call when only whitespace remains.

**The voice starts quickly but sounds disjointed.** This is a limit of per-sentence synthesis. The TTS model receives one sentence and knows nothing of the next, so it renders each as a standalone utterance. Prosody, which means rhythm, stress and intonation, does not carry from one sentence to the next. The fix is the ElevenLabs WebSocket API: forward Claude's text chunks straight to the TTS engine as they arrive, and drop the sentence buffer altogether.

**Playback has gaps or crackles.** Streaming the text and the audio does not by itself give smooth sound. A production assistant has to play consecutive audio chunks seamlessly, and that takes careful buffer management along with a pre-buffering strategy.